**The silent gap after a dropped connection**

Raj builds a document-tracking agent for an architecture firm. After an overnight network drop, the agent reconnected to its Model Context Protocol (MCP) server and looked healthy, yet three drawing revisions went unnoticed and nothing flagged the loss.

This is how existing MCP notifications behave, as SEP-3415 (created 2026-10-05) describes. They are delivered only on an open `subscriptions/listen` stream, so a disconnected client receives nothing. They have no cursor and cannot be resumed: whatever happens during a disconnect is lost, and the client cannot tell it missed anything.

The Events extension from SEP-3415, for protocol revision `2026-07-28` and later, suits Raj's case. An opaque, server-defined cursor lets his client resume after a disconnect. Replay is optional per event type, and `truncated: true` signals that events were skipped.